A handoff between two people gets the bucket into service. The cloud admin goes first, running a file supplied by the Claude Console that produces an Amazon S3 or Google Cloud Storage bucket along with a key and grants Anthropic access. Connecting the bucket and enabling the feature for each workspace fall to an Organization Admin, working in the Claude Console. This division of labor is part of setting up the Enterprise Frontier Safeguards (EFS) beta on Claude Platform.